**`content` in a tool result block**

The `content` property of a Claude API tool result block holds the output from running your tool, serialized as a string. A tool result block is what your application sends, inside a user message, to tell Claude what happened when a requested tool was executed. For a function that returns the current time, the Python block could be the following, where `tool_use` is Claude's request:

```python
{
    "type": "tool_result",
    "tool_use_id": tool_use.id,
    "content": "12:47:13",
    "is_error": False
}
```